**I'm new to the Claude computer toolset. What should my screenshot and cursor methods return, and what does Claude actually get?**

In a driver (your class that operates the desktop) for the beta computer toolset in Anthropic's Python and TypeScript SDKs, both `screenshot` and `zoom` return a `BetaScreenshotResult`, and Claude receives it as a single image block. The `cursor_position` tool returns a `BetaComputerCursorPositionResult`, which reaches Claude as text in the form `X={x},Y={y}`. In TypeScript, with `display` as your own desktop wrapper, the return statements look like this:

```typescript
// in screenshot()
return { data: await this.display.pngBase64(), mediaType: "image/png" };

// in cursor_position()
const { x, y } = await this.display.cursor();
return { x, y };
```